Thinking blocks, meaning `thinking` and `redacted_thinking`, are the second half of deleting a secret or personal data from a Claude conversation. First remove the text from every message and summary that holds it, and from `system` and `tools`; if a compaction block holds it, delete that block and start from a summary of your own. Next delete each thinking block that comes after the first place the text appeared. If it appeared in `system` or `tools`, delete them all. Safety and privacy take priority over preserved thinking.